A contractor joining a ski-resort operator's lift-maintenance project is told that the agents run on the company's own server. She follows a link to the setup instructions and finds that she can't read them. Her teammates, using the same link, can.

The product is self-hosted Claude Managed Agents, and access to it is gated. If the resort's Claude Console organization already has access and she belongs to it, she signs in to the Claude Console at https://platform.claude.com, switches to that organization, and reloads the documentation page. The switch is part of the procedure, because access belongs to the organization.

A company that has no access yet takes a different route: it contacts its Anthropic account team and requests access to self-hosted Claude Managed Agents.